Diego is designing a database table for an internal tool at a publishing house. The tool sets up agent workspaces, and he needs to know which columns to create for whatever comes back from each successful request.

The request is the Claude API's beta Create Environment call, `POST /v1/environments`. On success it returns HTTP 200 with an environment object, a single resource used for both cloud and self-hosted environments. Its fields are:

- `type`, always `"environment"`
- `id`, an identifier starting with `env_`, such as `env_011CZkZ9X2dpNyB7HsEFoRfW`
- `name`, the human-readable name
- `description`, a string, or null when unset
- `config`, the cloud or self-hosted configuration
- `metadata`, user-provided key-value pairs
- `created_at` and `updated_at`, RFC 3339 timestamps
- `archived_at`, an RFC 3339 timestamp, or null if not archived
- `scope`, an optional field holding `"organization"` or `"account"`

Diego makes the columns for `description`, `archived_at` and `scope` nullable.